A game studio engineer switches between Claude models and sends the same thinking settings to all of them, without knowing which ones each model takes. He can look this up in the Claude API's beta Models API: every model in `GET /v1/models` can report `capabilities.thinking.types`, with a `supported` flag for each of four thinking types.

With `adaptive`, the model chooses whether to think and how much. With `enabled`, the caller requests extended thinking and sets `budget_tokens`. With `disabled`, thinking is off. With `between_tools`, thinking is also off, but any short progress updates the model writes between tool calls are returned as thinking blocks. He wants a fixed budget for puzzle generation, so he confirms that `capabilities.thinking.types.enabled.supported` is true before sending `budget_tokens` to a given model.